Lighthouse, Carta Healthcare's clinical data abstraction platform, shows abstractors the supporting evidence and Claude's rationale for every data point it extracts. Abstractors are the trained staff who prepare patient records for clinical registries. With the evidence and rationale in view, they can validate findings and exercise clinical judgment rather than accept outputs. Anthropic's April 8, 2026 article says that building trust with abstractors came down to this transparency and that Lighthouse isn't a black box.